A Team or Enterprise member who moves between desktop, web, and mobile can generally reach Claude Cowork's task workspaces in any place where they use Cowork. The exception is a workspace linked to a local folder, which can host Cowork sessions only on desktop. These workspaces are Cowork projects, and the desktop-only limit applies to projects tied to a local folder.